The `demand-received` skill in the litigation-legal plugin of Anthropic's claude-for-legal repository gives an inbound demand letter a triage rating of substantial, debatable, weak, or frivolous, but it does not decide merit definitively. The skill describes the rating as "a read for triage." A formal merit opinion, it states, lives with outside counsel or with more thorough analysis.